Two boards mark the history of the M5Stack onboarding workflow in the cwc-makers plugin. The Cardputer-Adv, an ESP32-S3 device with native USB, is what it currently targets by default. Development, however, took place on an M5Stack Basic v2.6 (CH9102 bridge, ESP32-D0WDQ6-V3, 16 MB flash), after which coverage was generalized to the remainder of the Core family. The skill that holds this workflow is named m5-onboard.